The team behind a podcast-hosting service asks Claude questions in its work chat channels and reads a report of GitHub contributions each sprint. Since the company brought its own encryption key, Claude refuses the channel requests and the report is gone. An admin toggled the integration on and saw no difference.

Settings can't fix this. In a Claude Enterprise organization with a customer-managed encryption key (CMEK), Claude in Slack is off, and Claude declines requests even after an admin turns the product on. Three other features stay off whatever the organization's settings say: Claude smart reports, Claude Code contribution metrics from GitHub (in beta), and Claude Security (beta).

The team should plan sprints without those features. Its questions can go to chats on the web, in Claude Desktop or in the mobile apps, where the unified Claude experience is encrypted with the company's key.